**Can Claude actually pull numbers out of our Snowflake warehouse, or do I have to keep exporting CSVs for it?**

You can skip the exports if an admin sets up the Snowflake connector for Claude Tag. Once Snowflake is connected, Claude can run read-only queries against your organization's warehouse in any channel where the connector is turned on. You mention @Claude in a thread, ask your warehouse question, and Claude can answer with charts in that same thread.

Two limits apply. The access is for reading, so this connector is for querying data and not for changing it. And it only works in channels where the connector is on, so a channel outside its reach won't have Snowflake available.